**Surely happy customers and angry customers get different labels in Anthropic's sample ticket routing prompt for Claude?**

Not in that prompt. Its few-shot examples (solved sample tickets included to guide Claude) give praise and complaints the same intent, `Support, Feedback, Complaint`.

Example 2 is a note thanking staff for their compassion during a family funeral. Example 9 comes from a customer whose screen is blocked by ad pop-ups and who can't reach their account information. The expected output for the second one is:

```
<summary>The user requests help accessing their web account information.</summary>
<intent>Support, Feedback, Complaint</intent>
```

The thank-you note carries an identical `<intent>` line, and only its summary differs. The other two valid labels are `Order Tracking` and `Refund/Exchange`.